A product manager at an insurer learns that a new rule has passed and is told that the systems may not reflect it for more than a year. That estimate fits the historical figure in Anthropic's case study on DXC Technology, which says embedding a new regulatory rule has taken 12 to 18 months. The case study reports that DXC, using Claude, now embeds new regulatory rules in days. It gives a second measure of speed for regulated logic: DXC stood up a working version of a complex, regulated benefits calculation in eight hours. That version was 80% right on the first pass, so the manager should read the eight hours as the time to a working version rather than to a fully correct one. Both results are DXC's, as reported in the case study.